A yoga studio's part-time developer wants to know why the booking site can no longer look up a class that last ran in the spring. Zoom answers with HTTP 404 and this body:

```json
{
  "code": 300,
  "message": "Meeting not found."
}
```

Four causes are listed for this response in the REST API common-errors reference of the partner-built Zoom plugin for Claude, kept in Anthropic's knowledge-work-plugins repository. The meeting was deleted, the meeting expired, the meetingId is invalid, or the UUID was encoded wrongly. Expiry comes 30 days after last use.

Since the class has not been used for months, expiry is one candidate for the developer to check. The others are whether someone deleted the meeting, whether the stored meetingId is right, and whether a UUID that starts with `/` or contains `//` was double-encoded.